**Q: If I get really good at explaining what I want to an AI, do I still need to review what comes back? It feels like one skill should replace the other.**

You need both, according to the AI Fluency framework taught in Claude Academy's AI Fluency Framework Foundations course. The skill you are describing is Description, which helps you communicate your intentions clearly to an AI. Its flip side is Discernment, which helps you evaluate whether what you receive meets your needs. Description concerns what you send, and Discernment concerns what you get back. The framework treats the two as working hand-in-hand in a continuous feedback loop, so the evaluation step stays in place however well you describe the task.